**Are Claude Code's "You should know" checks basically free because of caching?**

*I assumed everything would come out of the prompt cache.*

Only part of it does. With the "You should know" mod on (a built-in plugin in Claude Code v2.1.287 or later), each check is a background request by a side agent to your session's model, and it counts toward your plan's usage limits or your API costs.

A check sends the conversation so far, tool results included, then the mod's own instructions and the text of your recent notes. The conversation portion is read from the session's prompt cache under the same terms as Claude's next request would be. The instructions, which run to several thousand tokens, are billed in full on every check, and so is the side agent's reply.